**Asking Claude for help from a GitHub thread**

A teammate types a request containing `@claude` into a pull request comment, and a reply appears on that same pull request, changing as the work advances until it holds the results. The same thing happens if the phrase is in an issue comment, a pull request review, or the title or body of an issue that was just opened. `@claude` is the default trigger phrase. This request-and-respond behavior of the Claude Code GitHub Action occurs when the workflow has no `prompt` input, and its name is interactive mode.